**Starting a Go service that needs schema-shaped JSON from Claude. What are my options for describing the schema?**

There are two, and they differ in both convenience and stability. Structured outputs constrain Claude's response to a JSON schema, and the Claude Go SDK lets you supply it either way:

1. **A Go struct.** The SDK generates and transforms the JSON schema from the struct and unmarshals the response into it. This route is in beta, so the request goes through `client.Beta.Messages.New`.
2. **A raw JSON schema.** You write the schema yourself, and the request can use the stable `client.Messages.New`.

Pick the struct if you are fine depending on a beta feature and want the schema generated from your type. Pick the raw schema if the service should stay on the stable method.